**How to check a journal's AI policy with Claude**

Many journals, funders and institutions have rules on AI use. They cover what you must disclose, who counts as an author, and whether you may use AI when reviewing other people's work. The rules vary from one body to another, and they change. Lesson 21 of the Claude Academy course AI Fluency for Scientists (beta), "Find out what you have to disclose," gives a three-step procedure and takes 3 minutes.

**Step 1. Survey your field.** In your course chat, ask Claude:

```
What are three journals in my field that have published AI policies? Link me to their policies, and give me an overview of what the policy is for each.
```

**Step 2. Examine your target journal.** Pick a journal you would like to submit to and continue in the same chat:

```
Find the AI policy of [a journal you'd like to submit to] and give me the link. Answer the five questions below from that policy only, not from what you already know.

1. Do I have to disclose that I used AI, and where does the disclosure go?
2. Which uses have to be disclosed, and which don't?
3. Can an AI tool be listed as an author, and who is responsible for the content?
4. What does it say about figures, images or data made with AI?
5. May I use AI when I review manuscripts for them?

For each question, give me a one-sentence answer, the exact quote it rests on, and the heading of the section the quote is in. If the document doesn't answer a question, say so, and tell me which other document might.
```

**Step 3. Verify.** Open the policy and locate every quote under the heading Claude named. Claude's answers tell you where to look, and the policy text itself is the authority. Since these rules change often, read the policy again each time you submit.